A value like `"2024-10-30T23:58:27.427722Z"` in a listing of skill versions from the Claude API appears under `created_at`, and a value like `"skill_01JAbcdefghijklmnopqrstuvw"` appears under `skill_id`. The string `"skill_version"` is found in the `type` field. Together with `id`, `name` and `description`, these make up each item of `data` in the sample successful (200) response from List Skill Versions, `GET /v1/skills/{skill_id}/versions`.